A ticket on Amara's board asks her to generate a link tied to one particular end-user record in Anthropic's API. She has searched the Python client for a top-level method that makes such links and found nothing.

What she needs is an action URL for a user profile. In the Anthropic Python SDK the method is nested under the user profiles resource: `client.user_profiles.action_urls.create(user_profile_id, **params)`. The profile's ID goes first, followed by the request parameters.

```python
# client is the SDK client; params holds the request's parameters
action_url = client.user_profiles.action_urls.create(user_profile_id, **params)
```

The HTTP path has the same nesting. The SDK sends POST /v1/user_profiles/{user_profile_id}/action_urls, and the result is a `UserProfileActionURL` object. `create` is the only method listed under `action_urls`, so Amara's ticket comes down to this one call with the right `user_profile_id`.